Commands that all run against the wrong AWS region, with no warning, can come from a "sticky" leak described in LEARNINGS.md of Anthropic's archived riv2025-long-horizon-coding-agent-demo repository, which rates it extremely hard to diagnose. A shell's `export AWS_REGION=<WRONG_REGION>` wins over this Makefile line:

```makefile
AWS_REGION ?= <TARGET_REGION>
```

A top-level `export AWS_REGION` in the Makefile then passes the possibly wrong region on to each subprocess. The root cause is the `?=` operator, which skips any variable already defined and counts exported shell variables among them.